**Forum answer: "The header says not to retry. Am I stuck?"**

> My upload to the Claude Plugins API got a `500` with `x-should-retry: false`. I can't tell whether the plugin exists, and the header seems to forbid trying again.

You are not stuck. The value `false` cautions you against repeating the request blindly, without first checking what happened. It leaves both checks available: resending the create after a failed Create a plugin request, and comparing the version list with your recorded `latest_version_id` after a failed Create a version request.

Your `500` is one of three cases in which you should find out what the first attempt stored. A lost response is the second, and an error that might follow your own retry is the third. A `503` with `error_code: "registration_pending"` is different, because it tells you that the files were stored.

You mention a plugin that may or may not exist, so I assume this was a create. Send it again. Success and `409 plugin_name_taken` are the two responses that answer your question. Anything else gets the ordinary treatment for a failed upload with that response. For example, a `400`, `401`, `403` or `413` means that this request stored nothing and the cause needs fixing, a `429` means waiting for the time in `retry-after`, and another `500` puts you back at this check.

That last case can loop, so bound it. Leave a backoff delay between uploads and choose your own maximum number of attempts. Once you hit it, stop sending and contact support with the `request_id`.